**Q: A colleague says Zoom raw video capture on Android drains the battery just like on iOS, and that cloud recording may suit us better. Is she right?**

She is. The Raw Recording guide in the Zoom plugin, a partner-built plugin in Anthropic's knowledge-work-plugins repository, gives Android the same battery and performance concerns as iOS and suggests considering cloud recording instead for mobile apps. If you still want raw frames, call `setDelegate` on a `ZoomVideoSDKVideoCanvas` and pass a `ZoomVideoSDKRawDataPipeDelegate`. Its `onRawDataFrameReceived` callback receives YUV frames as `ZoomVideoSDKVideoRawData`:

```kotlin
val canvas = ZoomVideoSDKVideoCanvas(context)
canvas.setDelegate(object : ZoomVideoSDKRawDataPipeDelegate {
    override fun onRawDataFrameReceived(rawData: ZoomVideoSDKVideoRawData) {
        // Process YUV frame
        // Note: Performance-intensive on mobile
    }
})
```